**My results page has become enormous**

*So my custom HTML page for a Claude API eval hillclimb started small, and after a few more rounds it's huge. I paste in every conversation and tool output for convenience. What should I cut?*

Those pasted items are the cause. Inlined transcripts, tool results and large artifacts multiply by cases x reps x rounds, where reps are repeated attempts at a case, so each round adds another full batch. Turn them all into links to their files. The one thing worth showing inline is the artifact that the grade depends on. Even that has a limit: an artifact from the held-out test split is never embedded, only linked.